**Back-to-back thinking blocks are checked together**

Back-to-back thinking blocks, those in one turn with no other block between them, are checked as a group on Claude API models with preserved thinking, such as Claude Opus 5.6. Code that leaves out thinking must omit the entire group or none of it. A separate rule covers a turn with an open tool call: send that turn's thinking back, so that Claude finishes the round with its reasoning.